The cost-buildup reference for the quote-build skill in Claude for Manufacturing says that cost lines respond differently as the order quantity changes. Material scales roughly linearly. Labor grows with quantity too, although a learning curve often improves it. Setup, the one-time cost of preparing a machine, does not scale at all: it remains the same cost and is simply divided by more units.